The `file` parameter of `client.beta.files.upload` can be a Node read stream, which makes `fs.createReadStream` a direct way to feed it in the TypeScript SDK. For Claude Managed Agents (beta), run the upload first and create the session afterward, because the session that mounts the file refers to the `id` in the upload result.

```typescript
import fs from "fs";

const file = await client.beta.files.upload({
  file: fs.createReadStream("data.csv"),
});
// file.id becomes file_id in the session's resources array
```